A head of research sees his scientists losing hours to routine chores, and AI use at his company is limited to a few enthusiasts. He asks how another firm spread it more widely.

At Charm Industrial, a carbon removal company that uses Claude, leadership launched a company-wide AI initiative six months before Anthropic's case study on the company. The case study says the initiative transformed Charm's culture. Employees share AI discoveries in dedicated Slack channels, and teams across the organization experiment with new use cases and learn from each other's successes. On the scientists' workload, Head of Product Kevin Niparko said: "We've eliminated much of the routine work that consumed our scientists' time, allowing them to focus on advancing our carbon removal technology."